**There are buttons under the diagram Claude made for me. I'm nervous to click because I don't want to lose the original. Do they replace it?**

You won't lose it. The buttons at the bottom of an inline visual, a diagram, chart or tool that Claude draws within its chat answer, send a follow-up. When you click one, a new visual appears below. The first one stays in the conversation, so you can scroll between the two. It's a way to go deeper, with what you saw in the first visual shaping your next questions. Inline visuals are a beta feature on all plans, on claude.ai web and the desktop apps but not yet on mobile.